A spreadsheet should be able to recalculate when its underlying data changes. For that reason Claude is told to put Excel formulas in cells, as in `sheet['B10'] = '=SUM(B2:B9)'`, and not to compute results in Python and hardcode them. Differences, ratios, percentages, totals and every other calculation fall under the instruction. It is headed "CRITICAL: Use Formulas, Not Hardcoded Values" in the `xlsx` skill of Anthropic's claude-agent-sdk-demos Excel demo.